**Q: I fixed a typo in one template file of a skill on our directory connector, and now Claude won't load the skill. It worked an hour ago! What happened?**

The edit probably triggered a scan. Anthropic scans skills that MCP servers serve from directory connectors, and from custom connectors in Enterprise organizations with security scanning turned on. Changing, adding, or removing a file gives the skill a new version.

The scan starts when Claude tries to load that version, and it fetches the listed files from your MCP server. Claude can't load the version until the scan finishes, which can take several minutes. The scan can also block the version, so waiting doesn't guarantee that it loads.